**Which built-in agent moved to Claude Code's main system prompt**

Claude Code's main system prompt took the place of a shorter, separate prompt for one built-in agent on January 5, 2027, when version 2.1.359 was released. After that change the agent worked from the main prompt and no longer from its own short one. The agent that was changed is named `general-purpose`.